**`user-added`, `user-removed` and `user-updated`**

These three web Zoom Video SDK events track participants in the Zoom plugin's Session Join Pattern. `user-added` and `user-removed` each deliver an array of users. The `user-added` listener is the place to create UI containers for newcomers, and the `user-removed` listener detaches the video of every departing user from the media stream. `user-updated` fires when a participant changes, for example in name or mute state, and is where UI state gets updated.

```javascript
client.on('user-removed', (payload) => {
  console.log('User(s) left:', payload.map(u => u.displayName));
  payload.forEach(user => {
    stream.detachVideo(user.userId);
  });
});
```